# Briefing: the `zoom-rtms` skill in the Zoom plugin

**Location.** The skill belongs to the partner-built Zoom plugin for Claude, in the GitHub repository anthropics/knowledge-work-plugins, at `partner-built/zoom-plugin/skills/rtms/SKILL.md`.

**Subject.** It covers Zoom Realtime Media Streams (RTMS), through which an app reaches live audio, video, transcript, chat and screen share data in real time from meetings, webinars, Video SDK sessions and Zoom Contact Center Voice.

**Role.** This is a reference skill. It is meant for use after routing to a live-media workflow, when the task involves processing real-time audio, video, chat, transcripts, screen share or contact-center voice streams. It directs Claude to prefer the `build-zoom-bot` skill first and then to use `zoom-rtms` for stream types, capabilities and RTMS-specific implementation constraints.

**Invocation.** The frontmatter marks the skill as not user-invocable and lists trigger phrases. A shortened excerpt follows:

```yaml
name: zoom-rtms
user-invocable: false
triggers:
  - "real-time media"
  - "rtms"
  - "raw audio"
  - "websocket media"
  - "live transcript"
  - "contact center voice media"
```

**Reading order for newcomers.** The skill sets out four steps:

1. Connection Architecture, which explains the two-phase WebSocket design.
2. SDK Quickstart, the recommended option and the fastest way to receive media.
3. Manual WebSocket, which gives full protocol control without the SDK.
4. Media Types, covering audio, video, transcript, chat and screen share.

**SDK references.** Zoom publishes an RTMS SDK reference for JavaScript at https://zoom.github.io/rtms/js/ and one for Python at https://zoom.github.io/rtms/py/.